Deep research across many steps, agent sessions lasting hours, and analysis that ends in a completed deck, spreadsheet, or document are example workloads that need the highest available capability on Claude Platform. The suggested starting model for them is Claude Fable 5.2, identified as `claude-fable-5-2`. Among the Anthropic models that every customer can use, it is the most capable, and it targets demanding reasoning and long-horizon agentic work.